**How to use the Entra token as the gateway credential in the Claude Office add-in**

The `claude-for-msft-365-install` plugin generates the Claude Office add-in's manifest with a script called `build-manifest.mjs`. If your LLM gateway already validates Microsoft Entra JWTs, checking the `aud` (audience) and `scp` (scope) claims against your own API resource, the add-in can authenticate to it with each user's Entra access token. That arrangement needs neither a separate `gateway_token` nor a hop through a bootstrap endpoint.

1. Confirm that the gateway checks `aud` and `scp` against your own API resource, because this option is meant for gateways that do.
2. Build the manifest with `gateway_auth_source=entra` and the keys it depends on:

```bash
node "${CLAUDE_PLUGIN_ROOT}/scripts/build-manifest.mjs" office manifest.xml \
  gateway_url=https://llm-gateway.your-org.example \
  entra_sso=1 \
  graph_client_id=<client-app-guid> \
  entra_scope=api://<resource-app-guid>/access_as_user \
  gateway_auth_source=entra
```

3. Keep the dependency chain complete. `gateway_auth_source=entra` requires `entra_scope`, and so it also requires `graph_client_id` and `entra_sso=1`. The build script enforces this.
4. Omit `gateway_auth_header` if you like, since `gateway_auth_source=entra` already implies `gateway_auth_header=authorization`.
5. Do not add `gateway_token`. The value would be ignored, and the script prints a warning.

With this manifest in place, the add-in attaches the Entra access token directly as `Authorization: Bearer` to every gateway call. It re-acquires the token silently before expiry. Users get zero-input single sign-on: they open the add-in and start chatting.